Ravi is on call at a small startup that uses the Claude API directly with an API key. From a bare terminal, with no tooling installed beyond curl, he needs to take one workspace off the list attached to the company's trace backend.

The beta Remove a Telemetry Destination Workspace endpoint handles it in a single request. He sets `DESTINATION_ID` to the telemetry destination's `tdst_...` ID, `WORKSPACE_ID` to the `wrkspc_...` ID and `ANTHROPIC_API_KEY` to his key, then runs:

```bash
curl https://api.anthropic.com/v1/organizations/telemetry_destinations/$DESTINATION_ID/workspaces/$WORKSPACE_ID \
    -X DELETE \
    -H 'anthropic-version: 2026-10-21' \
    -H "Authorization: Bearer $ANTHROPIC_API_KEY"
```

The key travels as a bearer token. Ravi first confirms the destination's list type, since the workspace's spans stop going there under `include` and start under `exclude`.